**Meeting Minutes: Kickoff for a Claude API Spend Review**

*Attendees: platform lead, two application developers. Topic: running `/claude-api cost-optimize` on a document-summarization service.*

**1. What we will receive.** The lead described two deliverables. The first is the cost profile and plan. It records the scope, quality bar and baseline, the token profile, each chosen lever (one cost-reducing change) with the measured expectation it carries, and each lever left out on purpose with the reason. The second deliverable is the changes.

**2. Features we can't use.** A developer asked whether levers that our platform doesn't offer should be left unmentioned. Agreed that they should not. They go in the report's "Levers skipped" section next to every other rejected lever, each with its reason, so whoever maintains the service later doesn't reopen the debate.

**3. Required reading before estimates.** No lever gets a savings figure until two Anthropic pages are fetched: the platform guide "Optimizing for cost and intelligence" and the Pricing page. The lead ruled out reusing prices that people remember. Per-model prices come from the Pricing page every time.

**4. Reading on demand.** One developer wants to pull usage and cost reports. The Usage and Cost Analytics API docs link to API reference pages that carry the full parameter and response schemas. The other developer wants to see the whole process run once. Anthropic's cookbook "Cost optimization on the Claude API" is a runnable end-to-end example:

`https://platform.claude.com/cookbook/cost-optimization-cost-optimization`

**Actions**
- Lead: write down scope, quality bar and baseline.
- Developer A: fetch the guide and the Pricing page, and note the dates for the report.
- Developer B: read the reference pages for the usage and cost report schemas.